GetYourGuide, a plugin in the Claude marketplace on claude.com, is described in its listing as a help for planning trips. According to that listing, users can build an itinerary, find inspiration and organize everything in one place. The listing says this applies whether a traveler is booking ahead or looking for last-minute ideas.